**CLI, Engineering, API: how the Terraform release is classified**

CLI as the surface, Engineering as the department, and API as the account type are the labels that Anthropic attached to its Terraform news of Dec 3, 2026. The release they describe is the beta Anthropic Terraform provider, a tool for handling Claude Platform resources as code. In the Claude changelog, the entry holding these labels appears under the title "Manage the Claude Platform with Terraform".